Parallel tool calls are possible inside a code execution container because each tool that allows a code execution caller appears to Claude's Python code as an async function. Claude can pass several calls to `asyncio.gather`, or wait on a single one with top-level `await`:

```python
result = await query_database({"sql": "<sql>"})
```

Here `query_database` is a tool you defined in a Claude API request. This async interface belongs to programmatic tool calling, the feature that lets Claude's code call your tools.